To take a participant's video off one particular element in a Zoom Video SDK for Web app, the app first needs a reference to that element. The Zoom plugin for Claude's video-rendering guide gets it by querying the selector `#video-${userId} video-player`, built from the participant's user ID. That reference then goes in as the second argument to the media stream's `detachVideo` method, making the call `stream.detachVideo(userId, specificElement)`.

```javascript
// Detach from specific element
const specificElement = document.querySelector(`#video-${userId} video-player`);
await stream.detachVideo(userId, specificElement);
```